Running a month-end close means knowing what order tasks go in, which tasks depend on others, and where each one stands. A finance team using Claude Cowork can get help with all three (sequencing, dependencies and status tracking) from a skill in the Finance plugin. That skill is called /close-management.